mcp-server-fhir, the experimental FHIR server in anthropics/healthcare, requests the SMART scope `user/*.rs` by default. A scope defines what a login may access, and the README describes this one as "one login, whole panel, read+search only." The server also adapts its scope syntax: against FHIR servers that do not advertise `permission-v2`, it negotiates from v2 down to v1.